**The Rate chats toggle and Claude Science feedback**

**Rate chats** is a toggle under **Organization settings** > **Data and privacy**. An Owner of a Team or Enterprise organization can turn it off to remove researchers' ability to provide feedback. This matters for Claude Science because safety feedback, which a member can send when Claude's safeguards pause a chat, includes a copy of that conversation and goes to Anthropic for future improvements to its safety systems.